**`domains.update` in Claude Tag: omitted fields stay as stored**

`domains.update` accepts `match`, `action`, or both for a domain entry, a Bundle's allow or block rule. Anything omitted keeps its stored value, including fields nested in `match`. The one exception is a switch between allow and block, which must include `ports`, `methods`, and `path_patterns`. This Python call changes only `methods`:

```python
import anthropic

client = anthropic.Anthropic()

domain = client.beta.organization.claude_tag.bundles.domains.update(
    "apr_01Tk7mWb4XcQ9dF2yLs8Vn3e",
    bundle_id="capp_011CZkZjLP1cWxj5EtMmdgbq",
    match={"methods": ["GET", "HEAD"]},
)
```

The Claude Tag API is in beta for Claude Enterprise organizations only.